**Zoom Video SDK command channel: what it is for**

The command channel is the Zoom Video SDK feature that lets participants in the same session exchange custom data. That description comes from the Linux command channel example in the partner-built zoom-plugin, part of Anthropic's knowledge-work-plugins repository. The example names four use cases: application-specific signaling, session transfer or waiting room coordination, real-time collaboration data, and custom control messages. In every case the exchange happens between participants who share one session.